# How to Record the Spend at a Budget Pause from the Managed Agents Stream (Python)

A billing dashboard for Claude Managed Agents can learn what a session cost at the moment it hit its budget without a second request. The figure is already on the event stream.

**Step 1: know the sequence.** A budget pause produces three kinds of event, in this order. Each thread emits `session.thread_status_idle` with `stop_reason: budget_reached` as it pauses. A `session.usage` event follows, holding a snapshot of cumulative usage and tracked list cost. Last comes `session.status_idle` with `stop_reason: budget_reached`.

**Step 2: hold on to the latest usage event.** `session.usage` always comes immediately before the budget idle, so the most recent one is the right snapshot.

```python
def wait_for_budget_pause(client, session_id):
    stream = client.beta.sessions.events.stream(session_id=session_id)
    last_usage = None
    for ev in stream:
        if ev.type == "session.usage":
            last_usage = ev
        elif ev.type == "session.status_idle":
            if ev.stop_reason.type == "budget_reached":
                return last_usage
```

**Step 3: ignore thread-level stop reasons for this decision.** The function tests only `session.status_idle`. A thread whose final request crosses the cap and also completes its turn reports `end_turn`, even though the session reports `budget_reached`. Code that waits for every thread to say `budget_reached` can miss the pause.

**Step 4: handle the mixed case separately.** If one thread is waiting on a tool ask (a tool call that needs a confirmation or result from your client) while another is paused at the cap, the session-level stop reason is `requires_action`. The function above does not return on that idle. Your tool handler should answer the ask in the normal way, since settling it triggers no model request.

Read the session's stream for this. The streams of child threads do not carry `session.usage`.